A 32-bit x86 deployment of a Zoom Windows Meeting SDK app needs two copies of the VC++ runtime DLLs, the Microsoft Visual C++ libraries distributed with the app. One set goes in `bin`, and the second goes in a subdirectory that x64 and ARM64 deployments delete altogether. That subdirectory is `bin/aomhost`, as described in the deployment guide of the Zoom plugin in Anthropic's knowledge-work-plugins repository.